**A retry that succeeded but cost more than expected**

A retry after a Claude refusal comes back with a normal answer, yet the bill shows no credit and a second charge for server tools. One fallback credit (beta) mode allows both results. It serves a retry at the normal price when the token check fails or redemption is unavailable. It also serves a retry that should have continued the refused response but didn't, which reruns the tools and bills them again. Errors remain possible, since a continued response with a failed token gets a 400 on models that reject prefill. That mode is `best_effort`.